**Server entries describe the connection; tool settings go elsewhere**

After migrating a Messages API request off the deprecated version of Claude's beta MCP connector, an entry in `mcp_servers` no longer says which Model Context Protocol tools are enabled. It keeps its connection fields:

```json
{
  "type": "url",
  "url": "https://mcp.example.com/sse",
  "name": "example-mcp",
  "authorization_token": "YOUR_TOKEN"
}
```

The settings that used to sit in `tool_configuration` are rewritten as MCPToolset objects (type `mcp_toolset`) inside the request's `tools` array. This layout goes together with a header change, from the deprecated `mcp-client-2025-04-04` to `mcp-client-2025-11-20`.